**Q: Our frontend and backend live in separate GitHub repos. Is a Claude project limited to one repository?**

No. Claude's GitHub integration lets you add several repositories to the same project for broader context, so your frontend and backend can sit side by side in the project knowledge. The constraint is on size: the content you select has to fit within Claude's context window. Since you pick files and folders from each repository when adding it, choose the parts central to your task instead of everything. Keep in mind that repository content can be added only to a private project, one you haven't shared with other people.